A data analyst at an insurance firm is charting which containers of agent memories on Amazon Bedrock have been touched recently. One store shows a last-changed time on a day when, as far as he knows, nobody edited it. It was archived that day.

The `anthropic_beta_bedrock_memory_store` resource in the Anthropic Terraform provider exposes three read-only timestamps, all strings:

- `created_at` is when the memory store was created.
- `archived_at` is when it was archived, and it is null if the store hasn't been.
- `updated_at` is when it was last changed.

Archiving explains what he saw, because archiving the store sets `updated_at` too. It does so the first time only. To separate archived stores from active ones, he should check whether `archived_at` is null, since `updated_at` alone does not say whether the change was an edit or the archiving.